An incognito chat counts as a chat with no tag value in Claude Platform's Usage and Cost Analytics API (beta header `analytics-usage-cost-2026-08-24`). This is true of every incognito chat. When a report is grouped by a chat and session tag, its usage and cost fall in the rows where `tags.claude_apps` is `null`, alongside other chats and sessions that had no value. Making the tag required leaves those rows in place.